# Folders that a Claude Code cloud session can be refused from writing to

A Claude Code cloud session can be stopped from writing into a folder that Windows or PowerShell executes code from. An edit refused this way falls to the user, who makes it personally on the computer identified in the error. The refusal includes the words `does not let a cloud session write into a folder that Windows or PowerShell runs code from`.